# How to download a chat file with curl through the Compliance API

You need a Claude Enterprise organization, a Compliance Access Key with the `read:compliance_user_data` scope, and a file ID from a message's `files` array in the Get chat messages response.

**1. Choose the output name.** Use the file's `filename` field from the chat messages or Get file metadata response, or decode the `filename*` parameter of the response header. In each case the name is untrusted. Reduce it to its base name, permit only characters that are safe on your filesystem, and reject it if it starts with `-` or `.`.

**2. Request the content.**

```bash
curl --fail-with-body -sS \
  "https://api.anthropic.com/v1/compliance/apps/chats/files/claude_file_01UaT9wBcDfGhJkLmNpQrSv7/content" \
  -H "x-api-key: $ANTHROPIC_COMPLIANCE_ACCESS_KEY" \
  -H "anthropic-version: 2026-10-21" \
  --output "dashboard_mockup_v1.pdf"
```

If the ID came from `generated_files`, change the path segment `files` to `generated-files`.

The command names the file with `--output` for a reason. curl's `-J` (`--remote-header-name`) option normally takes the name from `Content-Disposition`, but it doesn't read the `filename*` form, and this endpoint uses that form for all file names, including plain ASCII ones.

**3. Know the response.** The body is a chunked binary stream with these headers:

- `Content-Disposition: attachment; filename*=utf-8''<percent-encoded filename>`, in RFC 5987 extended form.
- `Content-Type`, the MIME type recorded for the stored content.
- `Content-MD5`, the MD5 digest of the served bytes, base64-encoded as RFC 1864 specifies.
- `Transfer-Encoding: chunked`, which is always present.